Now and then the listener process of an auto-parts marketplace dies with an unhandled exception. It happens right after a slow supplier-price lookup, when the process tries to hand the answer back to the agent.

Claude Managed Agents (beta) takes the output of a custom tool, a tool that the client runs, as a `user.custom_tool_result` event. Its `custom_tool_use_id` is the `id` of the `agent.custom_tool_use` event being answered, and `content` holds the text. A late result can be refused. With the Python SDK, catching `anthropic.BadRequestError` around the send keeps the listener alive. Here `event` is an allowed call and `result` is the lookup's output as text:

```python
try:
    client.beta.sessions.events.send(
        session_id,
        events=[
            {
                "type": "user.custom_tool_result",
                "custom_tool_use_id": event.id,
                "content": [{"type": "text", "text": result}],
            },
        ],
    )
except anthropic.BadRequestError as error:
    print(f"Answer to {event.name} refused: {error.message}")
```

The loop logs the refusal and carries on reading the stream.